# Field reference: reading a Claude API message that missed its schema

Structured outputs constrain Claude's JSON, or the input of a strict tool (`strict: true`), to a JSON schema you supply. A response that fails to match is rare. Models later than Claude 5.5 can flag it with the stop reason `schema_enforcement_failed`. The table describes that response part by part.

| Part | What it holds |
|---|---|
| HTTP status | 200, because the stop reason is not an error |
| `stop_reason` | `"schema_enforcement_failed"`, delivered in the `message_delta` event on a stream |
| `stop_details` | `null` |
| `content` | Possibly empty, and the JSON can be cut short or missing |
| Tool calls | The strict call that doesn't match is left out, along with every call after it; earlier calls can remain |
| Billing | The response is billed |

**Empty `stop_details`.** Each SDK spells the empty value its own way: `None` in Python, `nil` in Ruby and `Optional.empty()` in Java. Branch on `stop_reason`, since `stop_details` adds nothing here.

**Remaining tool calls.** A call that survives in `content` is still part of a response you must discard, so don't execute it. The tool runner in the Python and TypeScript SDKs skips such calls, with some exceptions.

**`parsed_output`.** The Python and TypeScript helpers expose parsed JSON in `parsed_output`. When `content` has no `text` block, that value is `None` in Python and `null` in TypeScript. Look at the stop reason before you read it.

**Scope.** Amazon Bedrock, message threads, batch results and OpenAI SDK compatibility each change what you receive, so the table does not describe them fully.